An engineer at a marketing agency runs two agents from one TypeScript codebase: one drafts campaign reports and the other tidies file names. He wants to try each job on a different Claude model without restructuring his code, and he isn't sure what value to type.

The Claude Agent SDK handles this through the `model` option of `query()`, the function that starts an agent and returns its messages. The SDK's Hello World example lists four values for the option: `"sonnet"`, `"opus"`, `"haiku"` and `"inherit"`. Because the option is part of each call, each of his agents can name its own model:

```typescript
import { query } from '@anthropic-ai/claude-agent-sdk';

const reports = query({
  prompt: 'Draft the campaign report',
  options: { model: "opus" }
});

const tidy = query({
  prompt: 'Suggest consistent file names',
  options: { model: "haiku" }
});
```

Trying another model means changing that one string.